**Q: Does Microsoft Foundry use a different caching threshold for Claude than Anthropic's own API?**

A: No. The minimum cacheable prompt length belongs to the model: each Claude model has one of four values, 512, 1,024, 2,048 or 4,096 tokens. That value applies wherever the model is available on the Claude API, Claude Platform on AWS, Claude Models on Google Cloud (Google managed) and Claude in Microsoft Foundry. Claude Sonnet 4.6, for example, has a 1,024-token minimum on any of those platforms that offers it.

Amazon Bedrock (`bedrock-mantle`) is the case to check separately. AWS operates it, and its minimums, failure behavior and usage field names are given in the [Bedrock prompt caching documentation](https://docs.aws.amazon.com/bedrock/latest/userguide/prompt-caching.html).